**Accessibility and Screen Recording permissions for Claude Desktop on macOS**

Accessibility and Screen Recording are the two macOS system permissions that computer use in Claude Desktop depends on. Computer use, which requires macOS 14 or later, lets Claude operate apps on screen. Accessibility allows Claude to click, type, and scroll, and Screen Recording allows it to see what is on the screen. The **Enable computer use** toggle does not take effect until both are granted. Each permission that is still missing has an **Open System Settings** button beside it; click that button and allow the permission.